**What the Claude Code routine fire endpoint sends back**

A Claude Code routine is a saved prompt, one or more repositories, and connectors that can run unattended on Claude Code on the web. The experimental endpoint `POST https://api.anthropic.com/v1/claude_code/routines/{routine_id}/fire` starts a run of one. It requires a claude.ai account on a Pro, Max, Ultra, Team, or Enterprise plan with Claude Code on the web enabled.

No SDK method wraps this call. The endpoint uses a token model different from Claude Platform authentication, and its usual callers, such as CI jobs and alerting webhooks, send the HTTP request themselves. Those callers therefore read the JSON directly and need to know its two shapes.

Success is `200 OK` with three string fields:

```json
{
  "type": "routine_fire",
  "claude_code_session_id": "session_01HJKLMNOPQRSTUVWXYZ",
  "claude_code_session_url": "https://claude.ai/code/session_01HJKLMNOPQRSTUVWXYZ"
}
```

The value of `type` never varies from `routine_fire`. The `claude_code_session_id` field identifies the Claude Code session created for this run. The `claude_code_session_url` field is meant for a person: opened in a browser, it shows the session on claude.ai, where someone can watch the run, review changes, or continue the conversation. The reply arrives once the session exists and carries no session output.

Failure uses the standard Anthropic error envelope:

```json
{
  "type": "error",
  "error": {
    "type": "not_found_error",
    "message": "<string>"
  }
}
```

The envelope holds two fields named `type`. The outer one is `error`, which distinguishes a failure from `routine_fire`. The inner one names the kind of error, here `not_found_error`, and sits beside a `message` string. Because the API is experimental, both shapes might change.